**What kinds of things can a hookify rule react to?**

The hookify plugin, in Anthropic's claude-plugins-official repository, lets each rule name one of five event types in the `event` field of its frontmatter. With `bash`, the rule matches commands run through the Bash tool. With `file`, it matches the Edit, Write and MultiEdit tools. A `stop` rule matches the moment the agent wants to stop, which makes it the one to use for completion checks. A `prompt` rule matches when the user submits a prompt. The value `all` matches every event.

A rule that watches shell commands for `rm -rf`, for example, sets the field like this:

```markdown
---
name: warn-dangerous-rm
enabled: true
event: bash
pattern: rm\s+-rf
---
```